# The parts of an eval loop, as seen in the Eval-Driven Agent Development workshop

An eval is a repeatable test of an agent's output. Anthropic's Eval-Driven Agent Development workshop, one of the Code with Claude workshop materials in the cwc-workshops GitHub repository, has participants build an eval for a slide-deck-generating Claude Managed Agent and then iterate the agent against it to see what the eval reveals. The repository is labeled as not maintained and not accepting contributions.

The eval has three components. The test set is `tasks.json`, which contains 5 task prompts. The rubric is `src/graders.ts`, a file of declarative grader definitions. The harness is `src/eval-runner.ts`, which runs every grader on every task. Outputs land in `runs/`, organized per task.

Decks are scored in two ways: programmatic checks and an LLM judge (a language model acting as a grader). A single task is graded with `npm run eval -- technology`, and the full set with `npm run eval -- --all`.

Iteration needs a reference point, which the workshop calls the baseline. On the first run, adding `--baseline` records the score, and later runs report deltas against it:

```bash
npm run eval -- --all --baseline
npm run show-baseline
```

The second command prints the stored baseline results again at any point.

The agent itself changes in rounds. The starting point is `resources/agents/00-naive.agent.yaml`, the baseline agent, and files numbered 01 through 04 in the same directory define the agent for each round.